Feasibility studies for solar installations are drafted by an agent that reads roof diagrams, researches equipment and writes a long report. After each Claude Opus upgrade, the developer rereads the whole prompt without knowing where to look.

The per-model prompting guides narrow the search:

- **Claude Opus 5** differs from prior Opus models in response length and verbosity, user-facing progress updates, written deliverable length, task scope and over-verification, subagent control and self-correction.
- **Claude Opus 5.5** differs from Claude Opus 5 in areas such as prompts written for thinking disabled and tools for complex visual inputs.
- **Claude Opus 5.6** differs from Claude Opus 5.5 in areas such as research and long agent tasks, progress updates, and the detail and length of written work.

On a move to Claude Opus 5.5, the diagram handling deserves review. On a move to Claude Opus 5.6, the research instructions and report length do.